The remote ticketing server behind a concert venue's chatbot offers dozens of tools, yet fans should only be able to check seats. The developer has been writing "never use the refund tool" into the system prompt and wants the request itself to limit the choices.

With the `mcp-client-2025-11-20` version of the beta MCP connector, which links the Messages API to remote Model Context Protocol (MCP) servers, tool settings belong in the `tools` array as MCPToolset objects, not in the `mcp_servers` entry. This pattern supports allowlisting, denylisting and per-tool configuration. For an allowlist, disable everything by default and enable the chosen tool by name:

```json
{
  "tools": [
    {
      "type": "mcp_toolset",
      "mcp_server_name": "venue-tickets",
      "default_config": {"enabled": false},
      "configs": {
        "check_seats": {"enabled": true}
      }
    }
  ]
}
```

The value of `mcp_server_name` matches the server's `name` in `mcp_servers`.